**Setting the escalation timer at the right hour**

An incident tool at a music-lesson scheduling app escalates storage outages at 72 hours, a number the developer remembered as the point where retries end. For its Google Cloud Storage bucket under Enterprise Frontier Safeguards (EFS, in beta), that timer fires too late.

The working deadline is earlier. To avoid losing Sealed Safety Data (prompts, responses, and model reasoning, encrypted in Anthropic's format), the team must restore the bucket within about 46 hours of the request and keep each workspace on that bucket. Anthropic stops retrying by about 72 hours after the request and then deletes the data. Nobody can recover it, and it doesn't go to Anthropic-managed storage.

The developer resets the escalation to fire well before 46 hours, adds a warning against moving workspaces to another bucket, and makes notifying the Anthropic account team the first step.